# Checklist: will Claude Code's Write tool replace this file?

The Write tool creates a file or overwrites one with the complete content that Claude provides. When the target already exists, work through these checks. Checks 3 and 4 apply to models other than Claude Opus 4.6, Claude Haiku 4.5, and older models, which always need the file to be read in the current conversation first.

1. **Encoding.** Write declines to overwrite some non-UTF-8 files. A file of Shift-JIS text is an example.
2. **Files that always need a read.** Is it a Jupyter notebook, or a file that Claude read only partially and that came back with a `PARTIAL view` notice? Files like these require the read on every model.
3. **Access.** Could Claude read the file without a permission prompt, and is the Read tool available in the session? If both answers are yes, Write can overwrite the file unread.
4. **Location.** A file outside your working directories might still need to be read first.
5. **Earlier views.** Has Claude already looked at the file through a shell command? Viewing it with the Bash tool can count as the read, subject to the same rules as for the Edit tool, which makes targeted edits.

As an example, suppose a project holds `notes.md` and `analysis.ipynb`, both unread and both inside the working directory. On a model outside the always-read group, `notes.md` can be overwritten once check 3 passes. The notebook stops at check 2 until Claude reads it.